**Q: What are the non-negotiable rules in policy-redraft?**

The policy-redraft skill in the regulatory-legal plugin of anthropics/claude-for-legal lists six hard guardrails and calls them "the load-bearing rules":

1. The output is a proposal, not an edit, so it goes to a new file.
2. Never close the gap in the tracker.
3. "Apply this for me" is not in scope.
4. Confirm the policy version before redrafting.
5. Make the smallest-possible edit.
6. Carry `[verify]` tags, which mark unverified items, through into the redraft.

If any of these would be violated, the skill tells Claude to stop and ask rather than continue.